**Where Claude Code fetches its releases**

Before version 2.1.116, Claude Code and its installer used a Google Cloud Storage address on `storage.googleapis.com` for releases. Anthropic moved both of them off that location in the 2.1.116 release. The address that they use in its place sits on a claude.ai subdomain and reads `https://downloads.claude.ai/claude-code-releases`.